A legacy Model Context Protocol (MCP) client, one that knows only the handshake-based protocol version, still works with a server that supports both that version and the newer stateless one. It sends its initialization as usual, the server answers according to the spec, and the two sides go on communicating in the older version. This is the old-client, dual-version-server scenario of SEP-2575, "Make MCP Stateless", which was created on 2025-06-18 and is preserved with Final status as a record of the accepted design.